`amount`, inside a session's `budget` in Claude Managed Agents (beta), is an integer written as a string and counted in cents. The value `"2500"` is $25 and the value `"500"` is $5. It sits under `max_list_cost` next to `currency`, which can only be `USD`:

```json
"budget": {
  "type": "limit",
  "max_list_cost": { "amount": "2500", "currency": "USD" }
}
```

The budget is an optional, hard cap on the session's list-priced spend. It has to be set in CreateSession. A session update can change or remove it, but cannot add one.